An expense-tracking app on the Claude API assigns categories to receipts. To improve its prompt, a developer pasted in eight worked examples, copied from the file of expected test answers because it was handy. Those eight receipts now score perfectly.

This is label leakage: the expected answer, or a near-paraphrase of it, sits somewhere the model can see during the eval. Few-shot examples (sample inputs with answers placed in the prompt) copy-pasted from the golden set, the eval's reference answers, are a common cause.

The check has to cover every place visible to the model:

- the prompt
- few-shot examples
- the system message
- tool descriptions
- files the agent can read

The developer looks through each for the expected answers, watching for reworded versions as well as exact matches. A tool description that cites a test receipt and its category leaks just as the pasted examples do.